The Parameter Fixation Strategy, in the scientific-problem-selection skill of Anthropic's Bio-Research plugin, draws a lesson from Illumina's short-read sequencing, whose apparent limitation spurred new algorithms and applications. The lesson is worded as "Constraints don't limit creativity—they focus it." The practical advice attached to it is for a scientist who feels stuck: fix one parameter, meaning one project-defining choice such as system or method, and watch resourcefulness emerge.